**Looking up people in Asana**

An email address is enough to fetch one Asana user, since `GET /users/{user_gid}` takes an email or the word `me` in place of `user_gid`. Listing the users of a workspace goes through `GET /users`, which needs the `workspace` parameter. To learn who the authenticated user is and which workspaces that person belongs to, the endpoint reference in Anthropic's asana-api skill (claude-tag-plugins repository) gives this expanded form of `GET /users/me`:

```
GET /users/me?opt_fields=name,email,workspaces.name
```